Staffing questions in a capacity plan go beyond employees already on the team, since contractor and vendor capacity and planned hires with their timeline count too, alongside headcount, skills and how people are currently allocated and utilized. Together these make up the People dimension, which sits beside Budget and Time as one of three planning dimensions in the `/capacity-plan` skill of Anthropic's Operations plugin.